A quoting supervisor approved a quote last week, and the customer has now asked for a small change. She wants to know whether the updated version could reach the customer on the strength of her earlier sign-off.

It cannot under the `quote-build` skill in Anthropic's Claude for Manufacturing plugin, whose rule is "Every revision goes through the gate." A revision is a customer-facing document like any other. It is drafted, it is shown with its diff against the prior revision, and it is released by the estimator. The skill states that nothing goes out because it is the second version of something already approved.

This matches how the plugin describes all of its skills: every skill that would change something pauses first, and nothing is applied, sent, or written to the plant's systems without the user's say-so.